**Tracing a 400 error or lost reasoning after a Claude tool result**

A 400 error on a Claude API request that returns a tool result can come from code that changed the preceding assistant message. Modifying reasoning blocks, shuffling them, or removing only part of a run produces that status. A filter that retains `thinking` while discarding `redacted_thinking` can trigger it too, since the turn is then incomplete. One failure may be silent: if every such block is stripped, a model like Claude Sonnet 5.5 no longer has the reasoning behind its call. All three cases come from altering the thinking blocks.